The `Me` context guide in the partner-built Common Room plugin says a user's Persona in Common Room, returned in the `Me` object for the currently authenticated user, influences how Claude should frame outputs. For an AE or AM (Account Executive or Account Manager), the focus should be pipeline, deals, expansion and close timelines. For an SDR or BDR (Sales Development Representative or Business Development Representative), it should be prospecting, warm signals and first-touch outreach.